**Which IAM policy does cma-server need for Secrets Manager, and who gets it?**

The release archive of self-hosted Claude Managed Agents includes the policy as `iam/aws-secrets-manager-policy.json`. Replace its placeholders, then attach the policy to the identity that the server runs as. You don't choose a separate login method, because the server authenticates to AWS the same way it does for inference.

On the server side, the settings file needs a `secret_store` section, which sends the secret of each new vault credential to AWS Secrets Manager:

```yaml
secret_store:
  type: aws_secrets_manager
  region: us-east-1
  prefix: cma-server/prod/
```

The `prefix` is a name prefix that you reserve for the server, and its identity should be confined to it. Run `cma-server validate-store` before the first start and after any policy change.